A game studio syncs a spreadsheet of its titles to Claude, labeling each project from the sheet's columns. The script uses the column heading "Team" as the label name, and every update is rejected with a `400`.

These labels are project tags in the Claude Admin API, in beta under the header `ce-project-tags-2026-10-09`. A tag pairs a tag key with a value, and tag keys are defined in claude.ai's settings. The response's `error.details.error_code` is `unknown_tag_key`, which means a name in `tags` isn't one of the organization's tag keys. The accompanying message reads "tags: every key must name a tag key defined in claude.ai's settings".

The fix is to list the organization's tag keys through the Admin API and match the `key` exactly. The developer replaces the column headings with a mapping to the `key` strings that the list returns.